**Who do I talk to about using PHI with a Claude model that requires 30-day retention?**

Contact Anthropic support (`support.claude.com`) or your account team, and ask about a separate HIPAA-ready organization. Hold back all protected health information (PHI) until they confirm that the organization is ready.

The models in question are the Covered Models: Claude Opus 5.6, and Claude Fable and Claude Mythos 5, 5.1 and 5.2, which require 30-day data retention unless your organization qualifies for zero data retention (ZDR). Switching an existing workspace to 30-day retention in the Claude Console is no substitute if your Business Associate Agreement (BAA) covers PHI only when you use ZDR. In that case, PHI must not pass through the workspace.